A wealth manager writes a short message to one longtime client who is nervous about markets and types, "This allocation is safe, and you can't lose." She assumes that wording rules matter only for brochures and websites.

The SEC compliance checklist used by the compliance skill in Anthropic's Claude for Financial Advisors plugin, a snapshot of the rules as of July 2026, says otherwise. Its language red flags apply to any audience and any channel, so a one-to-one note counts.

The checklist flags these words for rework: "guaranteed," "assure," "promise," "no risk," "risk-free," "can't lose," and "safe" when it is used as an absolute. Her sentence contains two of them, "safe" stated without limits and "can't lose," so both phrases need rewriting.